After carefully tuning her team's contract positions, attorney Grace hears that a plugin update is available. She hesitates, worried that updating will wipe her work, and she isn't sure where those settings are saved.

The Commercial Counsel plugin in Anthropic's claude-for-legal repository stores the team's configuration at this path:

```
~/.claude/plugins/config/claude-for-legal/commercial-legal/CLAUDE.md
```

That file survives plugin updates, so Grace can update and keep her positions.

The file is the team's practice profile, a plain-English document about how the team works. The cold-start interview (`/commercial-legal:cold-start-interview`) writes it, and every other skill reads it before doing anything. Because it is a document and not a config file, Grace can open it, read what the plugin learned and edit it directly.